A translation service runs on Claude Models on Google Cloud (Anthropic managed), and its organization has a Legacy Zero Data Retention (ZDR) arrangement. An engineer has a tested Cloud Storage bucket and intends to open the long-standing production workspace and point it there.

For this combination of platform and arrangement, the Claude Console route is a new workspace. The feature is customer-owned storage in Enterprise Frontier Safeguards (EFS, beta), which keeps a workspace's Sealed Safety Data in a bucket in your own cloud account. While creating the workspace, the engineer selects the **Enterprise Frontier Safeguards** card and the bucket.

One conversation comes first. Sealed Safety Data might go to Anthropic-managed storage at first for an organization on Legacy ZDR, so the engineer should talk to the Anthropic account team before selecting the bucket.